A product manager is planning next year's roadmap and needs to estimate how long it takes to get automated extraction working well for one clinical registry, a standardized collection of data on patients who share a diagnosis, procedure, or condition. Past projects ran for months, and she is looking for a reference point from a team using language models.

Carta Healthcare offers one. Its Lighthouse platform uses Claude to pull registry data from clinical documentation, and the company places feedback from its clinical abstractors straight into the prompts rather than building data science models and custom code from it. Hannah Glaser, Applied AI Applications Manager at Carta Healthcare, described the result in an Anthropic article dated April 8, 2026: "What used to take months of engineering and QA per registry now ships in a week." The figure is Glaser's account of Carta Healthcare's own experience.